**Leave the old token active: how long it applies**

**Leave the old token active** is an instruction for the Owner who creates a replacement connect token for a Claude Enterprise MCP tunnel. The connect token is what the tunnel client in the tunnel stack reads at startup. An install disconnects when its token is revoked, so the old one stays valid until each install has been switched and none uses it. This order is for routine replacement. A leaked token calls for the leaked credential response instead.